A middle school math teacher has fixed a confusing step in a lesson-planning tool that Anthropic publishes on GitHub. She wants to send her fix back and wonders whether any paperwork comes first.

It does. The anthropics/k12-teacher-skills repository, which holds the source code and evaluation framework for the agent skills included with Claude for Teachers, contains an Individual Contributor License Agreement (CLA), version 2.2, in the file `CLA.md`. The k12-teacher-skills project is owned and managed by Anthropic, PBC, which the agreement calls the "Company." Anthropic must have a signed CLA on file from each Contributor, indicating agreement with the license terms. The stated reason is to clarify the intellectual property license granted with Contributions from any person or entity. The teacher therefore needs to read version 2.2 and sign it so that Anthropic holds her agreement on file.